**Q: Expression and single-cell data in Claude Science: which sources?**

Anthropic lists three Claude Science skills in this group. Each is a pre-built Python skill that, if enabled, lets Claude query a specific database.

- `cellxgene-census` uses the CZ CELLxGENE Census. It filters 125M+ cells by type, tissue, or disease and pulls expression matrices straight into scanpy or PyTorch.
- `immgen-database` uses ImmGen. It checks the expression of a gene across mouse immune cell populations.
- `allen-brain-database` uses the Allen Brain Atlas. It queries gene expression, connectivity, or spatial transcriptomics across mouse and human brain regions.

Species coverage differs between the last two: the ImmGen skill concerns mouse cells, while the Allen Brain Atlas skill spans both mouse and human.